**No URL and no mount path in the rotation request**

Rotating the token of a GitHub repository mounted in Claude Managed Agents (beta) is a short call in Java, since the example restates neither the repository address nor its mount location. It points at the target with two IDs placed in different spots. The resource ID leads the argument list of `resources().update(...)`. The session ID sits inside the second argument along with the new token, where it is set by `.sessionId(...)` on `ResourceUpdateParams.builder()`.

```java
client.beta().sessions().resources().update(
    repoResourceId,
    ResourceUpdateParams.builder()
        .sessionId(session.id())
        .authorizationToken("ghp_your_new_github_token")
        .build());
```